**Q: I'm new to extended thinking on the Claude beta Messages API. My understanding is that "adaptive" hands the decision to Claude, and "enabled" means I pick the budget myself. Have I got that right?**

Yes. With `{"type": "adaptive"}`, Claude decides when to think and how much. With `{"type": "enabled"}`, known as manual extended thinking, you supply `budget_tokens`, and the value must be at least 1,024:

```json
"thinking": {"type": "enabled", "budget_tokens": 1024}
```

Thinking tokens count toward your `max_tokens` limit, so reasoning draws on the same allowance as the rest of the output. Also note that the accepted `type` values depend on the model, so confirm that the one you are calling supports the mode you choose.